**Decision guide: choosing a PagerDuty lookup endpoint**

Each question below maps to a read call in the PagerDuty REST API, as listed by the `pagerduty-api` skill in Anthropic's claude-tag-plugins repository.

**Who is on call right now?** Use `GET /oncalls`, which returns current on-call assignments. Narrow it with `escalation_policy_ids[]` when the question concerns an escalation policy (the ordered rules for notifying responders) or with `schedule_ids[]` when it concerns a rotation. `user_ids[]` and `since`/`until` are available too. Every result includes `user`, `schedule`, `escalation_policy`, `escalation_level`, `start` and `end`; expect `schedule` to be null in some results, since that can happen for users targeted directly.

**Who is next for each policy?** Add `earliest` to the same call, and only the next on-call per policy comes back.

**When is one particular person on call?** Do not look for `/users/{id}/oncalls`, because that path does not exist. Call `GET /oncalls?user_ids[]={id}` and combine it with `since`/`until` and `escalation_policy_ids[]`.

**Which value sets an incident's priority?** Fetch `GET /priorities`. It lists the account's levels from P1 to P5, and the `id` returned for a level is what an incident's priority reference needs.

**What tags exist, and what carries them?** `GET /tags` lists the account-wide tags, and `POST /tags` shares that path. For the tags on one user, team or escalation policy, use `GET /{entity_type}/{id}/tags`.

**What are stakeholders seeing?** Business services are PagerDuty's stakeholder-facing groupings. `GET /business_services/impacts` reports their current impact state, `GET /business_services` lists them, and `GET /business_services/{id}` returns one, with `PUT` and `DELETE` on that path and `POST` on the collection. Configured status dashboards are listed by `GET /status_dashboards`.